**Paused, queued, or impossible to interrupt**

A Claude Managed Agents (beta) session that stays paused on an approval may be waiting for a server whose tool results or approvals are being refused. One that stays queued or stalls may depend on a self-hosted sandbox worker, or a sandbox it launched, that is being turned away. One that keeps running despite attempts to stop it may mean the person or script sending the interrupt is blocked. Each case can come from an address left off the organization's IP allowlist (beta), which rejects requests from unlisted addresses.